**For browser use tab actions, should I attach a screenshot like I do for `navigate`?**

*My handler returns some text plus an image for every browser call, out of habit.*

Not for those. In the Claude API's browser use toolset, the tab-management members return only a `browser_state` block in their `tool_result`, with no `text` or `image` blocks alongside it.

The rule for the remaining browser use members is looser. Their results may contain `text` and `image` blocks, and they may add one `browser_state` block to that content. Split your handler accordingly: tab-management calls get the `browser_state` block alone, and the others get text and images with an optional single `browser_state`. Every one of these results also has to echo `"toolset_name": "browser"` from the call, or it is rejected.